Debugging a tricky logic error goes better when the reasoning comes before the conclusion. An application on the Claude API can have Claude work through the problem first and give its answer second, while the developer decides how much of the reasoning gets shown. The feature that provides this is called thinking. With adaptive thinking, Claude reasons when the request calls for it, so a given response may contain no `thinking` block.